**Where can I see which services Claude Tag is connected to? I also need to add another tool and give it two more GitHub repos.**

All three jobs start on the **Claude's connectors** tab, under **Claude's access** at `claude.ai/admin-settings/claude-tag`. The tab lists each service Claude connects to, that service's credentials, and where Claude may use each one.

To connect another tool, click **Add** on that tab. Be aware that the first credential you add for a service from this tab is on in every workspace and channel as soon as you save it.

For the extra repositories, open the **GitHub** page from the **Claude's connectors** tab and grant them there.